**Adding a marketplace and getting its plugin in one Claude Code command**

When the plugin you want comes from a marketplace you may not have added, Claude Code v2.1.275 or later can handle both steps from one line in an interactive terminal session. The marketplace is added only if it's missing, and afterward the plugin is either installed or shown in its details view. For a marketplace at `your-org/your-marketplace`, the line looks like this:

```text
/plugin install <plugin> --marketplace your-org/your-marketplace
```

This is the `--marketplace` option of `/plugin install`.